**`computer_toolset_20260801`, `browser_toolset_20260801` and MCP connector tools are closed to code callers**

`computer_toolset_20260801` (computer use) and `browser_toolset_20260801` (browser use) are Claude API toolsets whose `allowed_callers` field takes one value only: `"direct"`. They therefore cannot be used with programmatic tool calling, the feature in which Claude writes code that invokes tools inside a code execution container. Tools supplied through an MCP connector are excluded from programmatic calling as well. For tools that are eligible, the feature depends on the code execution tool at version `code_execution_20260120` or later.